# Why the HTTP method does not determine the permission

Claude Models on Google Cloud (Anthropic managed) assigns each API route one IAM permission from the `claude.googleapis.com` service, written as `resource.verb`. The verb often differs from what the HTTP method suggests.

**A GET that is not a `get`.** A self-hosted sandbox worker asks for work with `GET /v1/environments/{environment_id}/work/poll`, and that route needs `environments.processWork`. The neighboring GET routes need only `environments.get`: the environment itself, the queue at `/work`, its statistics at `/work/stats` and a single item at `/work/{work_id}`. `roles/claude.viewer` can therefore inspect the queue but cannot poll it.

**A POST under an environment that is not `environments.update`.** Updating a work item with `POST /v1/environments/{environment_id}/work/{work_id}` also falls under `environments.processWork`, as do that item's `/ack`, `/heartbeat` and `/stop` routes. The two permissions are separate.

**A DELETE that is an `update`.** Removing a session resource with `DELETE /v1/sessions/{session_id}/resources/{resource_id}` needs `sessions.update`. The same permission covers adding or changing resources, sending events and updating the session. Vaults follow this pattern too: deleting a credential needs `vaults.update`.

**A POST that creates without `create`.** A new credential is authorized by `vaults.update`, which also covers changing a credential and `POST /v1/vaults/{vault_id}`. Archiving a credential moves to `vaults.archive`, shared with archiving the vault, and reading one uses `vaults.get`.

**A check with its own verb.** Validating a stored MCP OAuth credential is a POST to `/v1/vaults/{vault_id}/credentials/{credential_id}/mcp_oauth_validate`, and it needs `vaults.verify`.

Only `roles/claude.user` and `roles/claude.admin` hold `environments.processWork`, `sessions.update`, `vaults.update`, `vaults.archive` and `vaults.verify`. A caller that lacks the permission for a route receives HTTP 403 from Google Cloud.